**Q: Honestly, I have no idea how big a scan my project needs. Does the Claude Security plugin for Claude Code expect me to know its settings up front?**

A: It doesn't. Two things shape a scan: scope, meaning how much of the tree it looks at, and effort, meaning how much work it does there. If you leave them unspecified, the plugin reads the repository before asking anything: how large the tree is, which directories hold real code, which branch you are on and whether there is a diff to scan. It then offers concrete choices with each option's cost stated. Every question includes an "I don't know" answer that resolves to a sensible default, and the plugin says what it settled on before work starts.